Rewording a single tool definition throws away more cached content than rewording the system prompt does. The tool edit invalidates the system prompt and every message behind it, while a system prompt edit invalidates what follows it, namely the rest of that prompt and the messages. Whatever is lost gets written to the cache again and charged at the write price instead of the read price. Position explains the difference: the Claude API assembles a request as tools, then system prompt, then messages, and prompt caching is a byte-exact prefix match over that sequence.